**When I'm chasing errors or latency, does the Grafana MCP Server have anything for logs and traces?**

It does. The Grafana MCP Server, a plugin in the Claude marketplace on claude.com, lists tools for logs, traces and requests, including these:

- `analyze_loki_labels`, named for analyzing Loki labels
- `find_error_pattern_logs`, named for finding error patterns in logs
- `diff_tempo_traces`, named for comparing Tempo traces
- `find_slow_requests`, named for finding slow requests

For errors, `find_error_pattern_logs` is the closest match by name, and for latency it is `find_slow_requests`. These tools appear in the same list as the server's dashboard, datasource and alerting tools.